Ravi is a data engineer at an agricultural cooperative that uses Claude through Google Cloud. He wants to see which crop-report agents ran this week and is assembling the address by hand. He has his project and his workspace ID, but he has stalled at the part of the path that asks for a location.

The location is `global`. On Google Cloud (Anthropic managed), the List Sessions endpoint of the Claude API, a beta endpoint that returns Managed Agents sessions, is called with `GET` at:

```
https://claude.googleapis.com/v1/projects/$ANTHROPIC_GOOGLE_CLOUD_PROJECT/locations/global/workspaces/$ANTHROPIC_GOOGLE_CLOUD_WORKSPACE_ID/invoke/v1/sessions
```

The host is `claude.googleapis.com`. The path names the project, then `locations/global`, then the workspace, and it ends with `invoke` followed by `/v1/sessions`. Ravi sets the two variables, sends a Google Cloud access token as a bearer token, and includes `anthropic-version: 2026-10-21` and `anthropic-beta: managed-agents-2026-04-01`.